**A teammate says we could drop compaction from our Claude coding harness and just open a new window each time. Is that reckless?**

It's a legitimate design. When an agent's context window is cleared, starting over with a brand new window deserves consideration alongside compaction. The reason is that Claude's latest models are extremely effective at working out where a project stands by looking through the local filesystem, and in some cases relying on that is preferable to compacting. If you go this way, spell out exactly how Claude should begin. Tell it which directory it may work in, which state files and git logs to review, and which check to run before it builds anything new.